**The `handle_tool_use` method**

`handle_tool_use(func_name, func_params)` is the method in Anthropic's Python customer support chatbot that runs the client-side tool Claude requested through the Claude API. It dispatches by tool name. For `get_quote`, it unpacks the arguments into the function and returns a string with the premium formatted to two decimal places. Any other name raises an "An unexpected tool was used" exception.

```python
def handle_tool_use(self, func_name, func_params):
    if func_name == "get_quote":
        premium = get_quote(**func_params)
        return f"Quote generated: ${premium:.2f} per month"

    raise Exception("An unexpected tool was used")
```